**The smallest request that adds a trusted issuer**

Mei is writing a provisioning script for a game studio. One step must tell Anthropic to trust the studio's identity provider, and she wants to know which values are mandatory and which she can skip.

That step is the Claude API's Create Federation Issuer endpoint, `POST /v1/organizations/federation_issuers`, which registers an OIDC issuer for workload identity federation. Only two body parameters are required: `issuer_url`, the `iss` claim value to match, and `name`, a slug that is unique within the organization.

```json
{
  "issuer_url": "https://id.studio.example.com",
  "name": "studio-idp"
}
```

Three more are optional. `check_jti` controls replay protection and defaults to true, `jwks` sets how signing keys are obtained and defaults to OIDC discovery, and `max_jwt_lifetime_seconds` defaults to 3600. The `anthropic-version` header is optional too. Her script must authenticate with an OAuth access token carrying the `org:admin` scope, since Admin API keys are not accepted.